**Q: For a plugin skill, step one is making the folders, right?**

No. In the implementation workflow of the skill-development skill, which ships in the plugin-dev plugin for Claude Code, creating the directory structure is the third step. Two planning steps precede it, and neither produces any files. The first, "Understand use cases", means identifying concrete examples of how the skill will be used. The second, "Plan resources", means determining which scripts, references and examples the skill needs. Scripts are executable code, references are documentation that Claude loads into context as needed, and examples are working code. Only after those two steps does the workflow move on to creating folders and writing SKILL.md.